**Troubleshooting: auto-reload ran while subscription credits were still unspent**

*Symptom:* A Claude Console organization is linked to a Claude Max, Ultra, or Team plan and receives the plan's monthly Claude API credits. Some of those credits remain, yet auto-reload has added purchased credits.

*Cause:* The organization holds two kinds of credit. Included credits come from the plan, and purchased credits are the ones you buy. Covered usage spends included credits first. Auto-reload, however, ignores them. It is based only on the purchased balance and reloads when that balance reaches your threshold, whatever is left of the included amount.

*What to check:*

1. Open the Console Billing page at `platform.claude.com/spending/billing`. The **Promotional credits** section lists the included credits with their amount and expiry date.
2. Compare your auto-reload threshold with the purchased balance alone, leaving the promotional amount out of the comparison. If the purchased balance reached the threshold, the reload was expected behavior.
3. Review which products your group uses. The included credits pay for the Claude Agent SDK, but they don't pay for Claude Code or for extra usage in the Claude apps. A remaining promotional balance does nothing for those two kinds of usage, and it doesn't raise the plan's usage limits in Claude or Claude Code.

*Related symptom:* If API credits don't appear at all in your claude.ai settings page, the issue is eligibility. Subscribers who aren't eligible don't see them there. Contact support if you believe you should qualify.